**Google Cloud has two Claude offerings. Which one can compact?**

*We're choosing between the Anthropic managed and the Google managed version, with Microsoft Foundry as a fallback. We need app-triggered conversation summaries on whichever we pick.*

All three options have it. On-demand compaction, where a request with the `compaction` parameter returns a summary in place of a reply, is offered on these platforms:

- Claude API
- Claude Platform on AWS
- Amazon Bedrock
- Microsoft Foundry
- Claude Models on Google Cloud (Anthropic managed)
- Claude Models on Google Cloud (Google managed)

The status is beta on every one of them, and the beta name is `compact-2026-09-04`. On Bedrock's `bedrock-runtime`, it is reached through the InvokeModel API, with the beta placed in the request body. The model that you call must also be one that supports on-demand compaction.